**Q: I've been reading the pre-meeting skill in Claude for Financial Advisors. My understanding is that a `PARTIAL` result is used as is, with no second attempt. Have I got that right?**

Yes. When a `source-extract` subagent, which reads one connected system, returns `PARTIAL`, the skill tells Claude to use it as far as it goes. Filled fields enter the prep doc as returned. Each unfilled field is marked "— pending [connector]" along with the reason the read gave.

Claude is told never to re-read to fill the gaps, because a read stops at `PARTIAL` in only two situations. In one, going on would take a write, and no read in this skill makes one. In the other, every call the read made returned an error, which a second read would only meet again.